**Blocked tools and preferences don't follow you to a new device**

A tool set to **Blocked** or **Always allow** on the old device doesn't keep that permission after an import. Language, theme, and notification preferences stay behind as well, together with environment variables for Code sessions. So do connectors, sign-ins, saved API keys, desktop extensions, marketplaces, plugin settings, and any plugin that the user didn't upload. None of these items are moved by an export from Claude Desktop on third-party (3P).